A team maintains an agent that spends hours refactoring a logistics company's routing code. The agent runs on Claude Opus 5.5, and the team has settled on how much the model reasons and when it must use a tool. They want to try the newer Opus model but expect to redo that request configuration first.

Claude Opus 5.6, with the model ID `claude-opus-5-6`, fits this job because it is built for long-running agentic coding and knowledge work. It accepts the same thinking, effort, and tool choice settings as Claude Opus 5.5, so those parameters can stay in the request when the model ID changes. Acceptance is a narrower promise than identical behavior: an effort level doesn't produce the same amount of thinking on the two models. Other changes, such as the 30-day data retention requirement on Claude Opus 5.6, can still break code written for Claude Opus 5.5.